An attestation visible on the claude.ai Security posture page, or recorded as an event in the Compliance API Activity Feed, may be missing when current results are fetched through the API. A whole control can be absent in the same way. Page, feed and API results do not always agree, and the cause is the response of the Security posture results endpoint, which leaves out certain controls and certain attestations (recorded human statements about how the organization stands on a control).